Each step of writing a trial protocol gets its own independent instruction file, a subskill. NIH protocol generation lives in `05-generate-document.md`. Protocol sections 9-12 come from `04-protocol-operations.md`, sections 7-8 from `03-protocol-intervention.md` and sections 1-6 from `02-protocol-foundation.md`. Clinical trials research and FDA guidance belong to `01-research-protocols.md`, while `00-initialize-intervention.md` gathers the device or drug information. These six files make up the `references/` directory of the clinical-trial-protocol-skill in Anthropic's Life Sciences Marketplace for Claude Code.